No markdown formatting, no code fences and no text apart from one JSON object: these are the output rules given to Claude in one of Anthropic's Python moderation prompts, whose reply is parsed afterward.

```
Respond with ONLY a JSON object, using the format below:
```

```
Do not include markdown formatting or code fences in your response.
```

Between those two lines the prompt describes a Boolean `"violation"` for whether the message should be moderated, a `"categories"` list of violated categories, and an optional `"explanation"` to include only if there is a violation. The function that builds this binary moderation prompt for the Claude API is `moderate_message(message, unsafe_categories)`.